`limited` networking paired with an explicit `allowed_hosts` list is the recommended configuration for a Claude Managed Agents (beta) cloud environment. Grant only the minimum network access the agent requires, and audit the allowed hosts regularly. A Python SDK example:

```python
environment = client.beta.environments.create(
    name="api-access",
    config={
        "type": "cloud",
        "networking": {
            "type": "limited",
            "allowed_hosts": ["api.example.com"],
            "allow_mcp_servers": True,
            "allow_package_managers": True,
        },
    },
)
```

The two boolean fields allow access beyond the listed host.